Halfway through outlining a grant proposal, Dana found that Claude had stopped taking her messages. She wanted to know whether to wait at her desk or come back another day.

The answer is in the error itself. Someone who reaches a Claude usage limit without usage credits enabled gets a message stating when Claude can be used again. It takes one of two forms:

- "5-hour limit reached - resets [time]"
- "You've reached your weekly limit. It resets [day] at [time]."

The first names a time and refers to the five-hour session limit. The second gives both a day and a time for the weekly limit. Dana saw these errors because usage credits, the pay-as-you-go option in Usage settings on paid Claude plans, were not enabled on her account. With credits on, Claude shows a different message and work continues.